A list of links to the pages found by a web search can be built from a streamed Claude Messages API response, because every result includes a `title` and a `url`. Results also include `encrypted_content` and `page_age`, and code that displays `page_age` has to allow for `null`. One example result, returned for a New York City weather question, had the URL `https://world-weather.info/forecast/usa/new_york/may-2025/` and a `null` page age. These items are found in the `content` array of the `web_search_tool_result` block, each labeled `"type":"web_search_result"`.